A developer on a real-estate listing site wants a separate place for staging traffic so that test calls stop mixing with production usage. She holds the organization developer role on Claude Platform and tries to set it up herself, without success.

What she wants is a workspace, which separates projects, environments or teams while billing and administration stay centralized. Only organization admins can create workspaces, so her role does not allow it. She asks an organization admin to create a "Staging" workspace.

The request should include a second item. Organization users and developers must be added to workspaces by an admin, so a new workspace does not become available to her automatically. The admin creates it and then adds her with a workspace role, such as Workspace Developer, which allows creating and managing API keys and using the API.